Marek, a platform engineer at a logistics company, starts the container that should let his team reach Claude through Amazon Bedrock with their work logins. It stops within seconds, and he begins changing YAML values at random.

The container runs Claude apps gateway, the self-hosted service in the `claude` binary (Claude Code v2.1.195 or later) that sits between Claude Code clients and a model provider. It reports boot progress on stderr. On a fresh database it logs the config load and the migrations, then a line like this:

```text
[gateway] 2026-06-10T17:03:21.512Z info claude gateway listening on http://0.0.0.0:8080
```

When the process exits before `claude gateway listening on` appears, the last line of stderr names the problem. Marek should stop guessing, read that final line, fix what it names, and start the gateway again.